Section 8.1 of `FDA-Clinical-Protocol-Template.md`, titled Efficacy Assessments and shipped with the clinical-trial-protocol skill in anthropics/healthcare, says that any definitions used to characterize outcomes should be included and explained fully. It gives three examples: the criteria for determining the occurrence of acute myocardial infarction, the characterization of a stroke as thrombotic or hemorrhagic, and the distinction between a transient ischemic attack and a stroke.